**Sorting remote sessions by update time is limited more tightly**

Polling cloud sessions in order of their last update can bring a 429 from the Claude Compliance API before the shared per-minute budget is spent. Requests of this form also count against a lower limit kept for each parent organization:

```http
GET /v1/compliance/apps/sessions/remote?order_by=updated_at
```

Two other limits work alongside the shared one in the same way and also answer with 429 when used up: the second request budget on the remote session endpoints, and the lower limit belonging to the Security posture endpoint.